When a component or the whole app is torn down, a React Native app embedding the Zoom Meeting SDK should remove its listeners and subscriptions, and it should exit the meeting and free SDK resources cleanly. Ahead of any release update, Zoom's quarterly version enforcement windows need another look. The Meeting SDK React Native 5-Minute Preflight Runbook, shipped in the Zoom plugin for Claude, groups this advice under cleanup and upgrade posture.